A finance lead at a furniture retailer used to run usage reports for her team and one morning found she couldn't. She asked the IT administrator who had taken that access away. He had no note of it.

The answer is in the Claude Compliance API activity feed. Smart Reports are aggregate analyses of an organization's usage, and a member can be given a delegated scope: the directory groups, or the values of one directory attribute, that they may run those reports on. Each change to that scope is recorded as a `claude_insights_resource_access_updated` activity:

```
GET /v1/compliance/activities?activity_types[]=claude_insights_resource_access_updated
```

The required `account_id` field (for example "user_01HX...") names the member whose scope changed, so he matches it to her account. The change comes either from an organization admin setting or revoking the scope, or from Smart Reports itself, a system actor, when a member leaves the organization.